**My manager wants reasons before we switch on citations in our Claude PDF app. What do we actually gain?**

Claude's citations feature, which shows where in the source documents information comes from, brings four benefits to PDF-based applications:

- **Verification:** users can check Claude's work by going back to the source.
- **Confidence:** knowing where information comes from builds trust in AI responses.
- **Transparency:** the AI's reasoning process becomes visible and auditable.
- **Accuracy:** citations encourage more careful information extraction.

For Claude on Amazon Bedrock, the request change is small: add `"citations": {"enabled": True}` to the document dictionary that carries the PDF. The response then comes back as text parts plus citations content parts, which map statements to the document, page numbers and exact text behind them.